**Three server-side Claude features that leave nothing behind**

*Experienced dev, skeptical by habit: the advisor, tool search and compaction all do work on Anthropic's side. What persists afterward?*

In the Claude Messages API, each one finishes with the response. The `advisor` tool returns the advisor model's output in the API response and stores nothing server-side afterward. The `tool_search` tool, run by Anthropic, searches the request's tool definitions in memory per call and also stores nothing. Threshold compaction (`context_management`) returns its results, which are round-tripped statelessly through the API response.

All three are eligible for zero data retention (Legacy ZDR and the beta Enterprise Frontier Safeguards ZDR). None is HIPAA eligible, so organizations with HIPAA readiness enabled must keep protected health information out of them.